# Why the Small Business plugin distrusts QuickBooks summaries

Anthropic's Small Business plugin, kept in the `anthropics/knowledge-work-plugins` GitHub repository, bundles skills that help Claude with finance, sales, marketing, operations and hiring work. Some of those skills call QuickBooks tools, and a shared file, `small-business/shared/quickbooks-report-traps.md`, governs how they read the results. It catalogues seven ways in which a QuickBooks tool can hand back a confident, wrong number. Its rules bind every skill that calls any QuickBooks tool, whether for reports, aging or payroll, and each such skill must apply all of them.

One idea runs through the file. A QuickBooks response may carry a convenience answer, such as a `summary` object or a readiness flag, alongside the detailed rows. When the rows say otherwise, the convenience answer is not to be trusted. The instruction is direct: "Total the rows yourself, and believe the call that returned rows."

The profit-and-loss (P&L) report, Trap 2 in the file, shows the idea at work. In the file's example, the rows total `Expenses` at USD 984,590.63, while the top-level summary shows `totalExpenses: 0`, `summaryBreakdown.expenses: 0`, a `grossProfit` equal to total income and `grossProfitMargin: 100`. The `netIncome` field is right, since it is computed from the real expense figure. That correct field hides the problem: nothing looks wrong until a skill reads `totalExpenses`, `grossProfit` or `grossProfitMargin` directly and reports a business with no costs and a perfect margin.

The file is careful about its own scope. It calls itself a connector-specific gotcha list that records the real behaviour of one connector, and says it is not a preference for or against QuickBooks. For MYOB, NetSuite and Xero, it says the same read-the-rows discipline "almost certainly applies," while stating that nothing in it has been verified against them.